`infringement-triage`, a skill in the ip-legal plugin of Anthropic's claude-for-legal repository, has Claude check the `## Available integrations` heading of the user's practice profile. It names two integrations, CourtListener and Solve Intelligence, and says each affects whether the triage can cite case law, prior rulings or prior art. The skill also reads the profile's decision posture on subjective legal calls, and it states that it never concludes on a subjective threshold.